**I think the MCP group charter template is missing a useful section. Is changing it just an ordinary edit, like fixing a typo on a page?**

No, the template has a formal route for changes. The charter template for Model Context Protocol (MCP) working groups and interest groups was adopted by SEP-2149, where SEP stands for Specification Enhancement Proposal. To alter the template, you need a Process SEP. The same mechanism covers the rules in "Working Groups and Interest Groups": those rules and the template are changed together by a Process SEP.

Keep this separate from editing one group's own charter. A change to an individual charter follows the "Amending or retiring a group" process and adds a row to that charter's Changelog.